**We exported the allowlist from the Egress section of Claude Desktop on 3P. Is that everything our firewall team needs?**

Not always. In Claude Desktop on third-party (3P), the **Egress** section of the in-app configuration window computes an allowlist from your current settings, but it can omit the hosts for four features:

* the local Microsoft 365 connector
* automatic plugin updates in local Code sessions
* **Sign in with Claude Console**
* Import from claude.ai

If your organization uses any of these, add their hosts to the exported list yourself and allow them on the perimeter firewall, the corporate boundary that controls what the device can reach. Their absence from the **Egress** list doesn't mean that the features work without them.